**How spArxx.io Records a Creative Work on a Blockchain**

spArxx.io is a connector listed in the Claude marketplace at claude.com/marketplace/plugins/sparxx-io under the title "Zero-Knowledge Blockchain Timestamping." Its purpose is to let people prove that they made something first by timestamping their creative work on the blockchain, working through Claude or any MCP-enabled AI agent. MCP is the open standard that Claude uses for secure, authenticated tool access.

*What goes in.* spArxx.io calls its process "zero-knowledge by design." In its usage, the term means that the service does not receive the work itself. The file is never uploaded, watermarked or altered. The only thing that reaches spArxx.io, by its account, is the file's cryptographic fingerprint, so the contents of the file remain private to the creator.

*What comes out.* The creator receives a timestamp. spArxx.io describes it as an independently verifiable record of having registered the work first, and it presents the service as a tool for human creators to register and protect what they brought into existence.

*Where the record is anchored.* Each timestamp anchors to the Polygon blockchain. spArxx.io states that the timestamp stays independently verifiable forever after, with "no trust in spArxx.io required beyond the public chain itself."

These claims address two separate questions. The zero-knowledge design concerns what the company can see, which it says is a fingerprint and not the file. The Polygon anchor concerns what a person must rely on when checking the record later, which it says is the public chain and not the company.